# Where does the data go? A guide to interpreting Workspace storage values

This guide covers the read-only `inference_data_privacy` attribute of the `anthropic_beta_workspace` data source in the Anthropic Terraform provider (`anthropics/anthropic`, public beta), which is read only with `efs-2026-10-01` in `betas`. Under it, `safeguards_storage` describes the data that Anthropic's safeguards systems retain, and `transcripts_storage` describes copies of transcripts and cases, which are Anthropic's safety findings about those transcripts. A recent change to either may not have taken effect yet.

**If `safeguards_storage` is `external`,** the retained data is sent to External Storage. Look at `external_storage_id` to learn which one.

**If `safeguards_storage` is `internal`,** External Storage isn't used. The destination is Anthropic's storage, unless the Workspace is on a cloud provider's platform, where it is that provider's storage.

**If `safeguards_storage` is `none`,** the organization's zero data retention applies. That remains true even if External Storage is still attached to the Workspace.

**If `transcripts_storage` is `external`,** transcript and case copies are sent to the External Storage identified by `external_storage_id`.

**If `transcripts_storage` is `internal`,** there is no External Storage, and therefore no copies are made.

**If `external_storage_id` starts with `estrg_`,** it is the usual form of External Storage ID. The read-only string appears in both `safeguards_storage.external` and `transcripts_storage.external`.

**If `external_storage_id` looks like `arn:<partition>:s3:::<bucket_name>`,** it is a bucket ARN. Through Claude Platform on AWS, storage with a `provider_config.type` of `aws` uses this ARN as its ID, and `<partition>` is the partition of the region that the bucket is in.